Which identifier did a Claude API developer need in order to have thinking blocks managed automatically? The capability arrived on October 28, 2025 as an expansion of context editing, the set of strategies for automatic handling of conversation context. Anthropic called it thinking block clearing and identified it as `clear_thinking_20251015`. The digits in that identifier read 20251015, which differs from the October 28 date of the announcement.